A developer may notice that an SDK for the Model Context Protocol (MCP) still ships a feature that the specification has already moved to the Removed state. This is permitted, because deleting a feature from the specification does not force SDK releases to lose it. To learn when the feature will leave a particular SDK, the developer should consult that SDK's revision-support policy.